# Decision guide: changing, checking or removing an organization resource

Each method in this guide is a beta method under `client.beta.organization` in the Anthropic TypeScript SDK, and each takes an ID followed by `{ ...params }`. Start from the resource you hold.

## You hold a telemetry destination ID

The base path is /v1/organizations/telemetry_destinations/{destination_id}.

- To look at the destination, choose `telemetryDestinations.retrieve(destinationID, { ...params })`, a GET that returns `BetaTelemetryDestination`.
- To alter it, choose `telemetryDestinations.update`, a POST with the same return type.
- To test it, choose `telemetryDestinations.test`. This POST adds `/test` to the base path and returns `BetaTelemetryDestinationTestResponse`.
- To get rid of it, choose `telemetryDestinations.delete`, a DELETE that returns `BetaDeletedTelemetryDestination`.

## You hold a webhook endpoint ID

Here the base path is /v1/organizations/webhooks/{webhook_endpoint_id}.

- Reading calls for `webhooks.retrieve(webhookEndpointID, { ...params })` (GET), and editing calls for `webhooks.update` (POST). Both give a `BetaOrganizationWebhookEndpoint`.
- Replacing the signing secret calls for `webhooks.regenerateSigningSecret`. It posts to the base path plus `/regenerate_signing_secret` and gives a `BetaOrganizationWebhookEndpointSigningSecret`.
- Removal calls for `webhooks.delete` (DELETE), which gives a `BetaDeletedOrganizationWebhookEndpoint`.

## You hold a directory connector ID and want to manage a block

Connector request blocks live at /v1/organizations/connector_request_blocks/{directory_connector_id}, and the verb for writing differs from the two resources above. Put a block in place with `connectorRequestBlocks.set(directoryConnectorID, { ...params })`, a POST whose result is `BetaConnectorRequestBlock`. Lift it with `connectorRequestBlocks.delete(directoryConnectorID, { ...params })`, a DELETE whose result is `BetaDeletedConnectorRequestBlock`.